**What should my results file look like so the Cookbook's RAG chart picks it up?**

I've built my own retriever variant and would love to see it next to the baseline, but I'm unsure where to save the numbers or what to call them.

**Answer:** Copy the format that the Claude Cookbook's "Retrieval augmented generation" guide (July 2, 2024) uses for its baseline summary in Python:

```python
with open("evaluation/json_results/evaluation_results_one.json", "w") as f:
    json.dump(
        {
            "name": "Basic RAG",
            "average_precision": avg_precision,
            "average_recall": avg_recall,
            "average_f1": f1,
            "average_mrr": avg_mrr,
            "end_to_end_accuracy": e2e_accuracy,
        },
        f,
        indent=2,
    )
```

The guide's charting helper, `plot_performance`, reads every `.json` file in `evaluation/json_results` by default. Save your variant there under a new filename, give it its own `name` for the legend, and keep the five metric keys spelled exactly as shown.